**After patching faster, what's the next thing Anthropic tells security teams to get ready for?**

The second recommendation in "Preparing your security program for AI-accelerated offense" is to prepare for a much higher volume of vulnerability reports. Anthropic expects that over approximately the two years following the post, the processes organizations use to receive, prioritize and fix vulnerabilities will be under far more pressure than they were when it wrote. That expectation covers both an organization's own code and the software it buys from vendors. Anthropic says a Vulnerability Management process should plan for many more patches, coming from vendors and from upstream.